An operations coordinator at a property management firm, Derek, spends most days on repetitive paperwork: weekly summaries, intake forms, and the occasional small fix to an internal script. None of it is deep, but there is a lot of it, and he wants a model suited to that volume.

Claude Sonnet 5.6 fits the description. Anthropic built it for everyday coding and professional work, aimed at high-volume tasks. The examples Anthropic names are fixing bugs, drafting reports, and filling in forms, which cover Derek's script fixes, his summaries, and his intake paperwork. Anthropic describes its sibling model, Claude Opus 5.6, in terms of long, complex jobs such as auditing a large codebase. Derek's steady stream of routine tasks matches the work Sonnet 5.6 is built for.